Developers who want to handle GitLab work without leaving Claude Code can do so through a marketplace integration that links Claude Code straight to their GitLab instance. The areas it covers are Git repositories, merge requests, CI/CD pipelines, project issues and wiki documentation. This DevOps integration is listed in the Claude plugin marketplace under the name GitLab.